**Length of a protocol's background and rationale**

Approximately 3-7 pages is the example length for the brief overview that presents a trial's background and rationale, and a writer may point readers to the Investigator's Brochure (IB) for further detail. In the NIH/FDA clinical trial protocol template, this overview is Section 2, Introduction. All of its text belongs under subheadings such as 2.1 Study Rationale and 2.2 Background, with nothing entered beneath the main heading itself. The template is an asset of Anthropic's clinical-trial-protocol skill in the anthropics/healthcare repository.